Picture a Messages API request sent with `speed: "fast"`. Claude refuses it, the SDK tries the next model, and this second call fails instead of returning an answer. A likely cause is that the second model lacks fast mode while the retry still asks for it. Client-side fallback, the beta SDK middleware behind the retry, doesn't drop that setting for you. It has to be removed if a model on your fallback list has no fast mode.